A paraplanner pulls a client's private holdings and finds dollar amounts with no fund name, no strategy and no vintage year beside them. The size of one position makes her fairly sure which fund it is, and she is tempted to label it.

Anthropic's `/alts-brief` skill, part of the Claude for Financial Advisors plugin, anticipates this gap. According to the skill, Addepar returns fund name, strategy and vintage, while iCapital may return none of them. When iCapital leaves them out, the skill tells Claude to take the details from the advisor, from an uploaded statement, or from a document in the firm's document store, rather than inferring them. This fits the skill's wider rule that fund names never come from a guess or from knowledge of the manager. The paraplanner's route is to upload the statement or ask the advisor.